Marta builds a Windows tool for a training company and wants to record whatever an instructor shows on screen, which means getting at the pixels herself instead of only displaying them. The Windows screen-share subscription guide in the video-sdk skill of the Zoom plugin (`partner-built/zoom-plugin` in the `anthropics/knowledge-work-plugins` repository) covers this with the Zoom Video SDK's raw data pipe, which hands share frames to application code.

She writes a class deriving from `IZoomVideoSDKRawDataPipeDelegate` and overrides two methods. The first receives each frame, and the second reports whether the stream is running.

```cpp
class ShareRawDataDelegate : public IZoomVideoSDKRawDataPipeDelegate {
public:
    void onRawDataFrameReceived(YUVRawDataI420* data) override {
        // handle the frame
    }
    void onRawDataStatusChanged(RawDataStatus status) override {
        // handle stream start or stop
    }
};
```

An instance of this class is what she later passes to the pipe's `subscribe` call.